**We're thinking about using Vercel's Chat SDK for our front end. Is there a Claude Managed Agents example for it, and what does it do?**

Yes. The Chat SDK quickstart for Claude Managed Agents (beta) is a research analyst that users talk to in a browser chat built with Vercel's Chat SDK. Each conversation is one persistent session, a running agent instance that holds the transcript and runs tools in a sandbox. That session streams its reply into the chat, and a live feed shows the tool calls while the reply comes in. The runnable code is under `managed-agents/chat-sdk` in the `anthropics/claude-quickstarts` GitHub repository.